A grocery chain's developer reaches Claude through Amazon Bedrock and is building a reorder assistant. After each stock lookup, the assistant should weigh what it found before contacting a supplier. That calls for interleaved thinking, in which Claude reasons between tool calls.

Amazon Bedrock offers it through the Messages API, with Available status for:

- Claude Fable 5.1 and 5
- Claude Mythos 5.1 and 5
- Claude Opus 5.5, 5, 4.8 and 4.7
- Claude Sonnet 5.5 and 5
- Claude Haiku 5.5

The beta on this platform covers one model, Claude Haiku 4.5, which interleaves only with the deprecated extended thinking and the `interleaved-thinking-2025-05-14` header. The developer should not borrow the list for Amazon Bedrock (bedrock-runtime), which differs: Claude Opus 5.6, for example, appears there and is absent from the Amazon Bedrock list.